**When a smaller prompt leads to more turns**

After content is moved out of a Claude API prompt, the model may have to go and get it. A document once read inline might now cost a tool call, and tokens removed in one place can be offset by tokens added in another. This risk applies to all three forms of input reduction: trimming, deferral through tool search or skills, and efficient-access tools. Whether a given one stays in the application is a question for the eval.